Mei, a freelance infrastructure consultant, is writing a runbook for a client whose automated jobs belong to several Claude API workspaces. She needs to document which credential manages those memberships and where it comes from.

The Claude API has five Service Account Workspace Member endpoints: list, create, get, update and delete. Their paths begin with `/v1/organizations/workspaces/{workspace_id}/service_accounts`. Every one of them requires an OAuth access token with the `org:admin` scope.

That token has two possible origins. The first is a login command:

```
ant auth login --scope org:admin
```

The second is a workload identity federation (WIF) rule. Anthropic's guide "Manage WIF with the Admin API" is the related reference.

Mei adds one warning to the runbook: these five endpoints do not accept Admin API keys, and that applies to the list and get calls as well as to create, update and delete.